An AI-written draft of a teacher's values may contain phrasing that sounds like someone else, leave out something important, or include statements that are untrue. A careful read followed by fixing, adding, and cutting deals with those three problems. This revision is the final step of Part I, "Draft your value document," in Lesson 8 of the AI Fluency for K-12 Educators course on Claude Academy.